A consultancy sells one field-service assistant to many clients, and each client buys AI through a different cloud. One uses AWS, another Google Cloud, a third Microsoft. The assistant depends on Claude requesting a technician's schedule and a parts lookup in the same reply, and the lead engineer wonders whether some clients need a one-request-at-a-time fallback.

That behavior is parallel tool use, where a single Claude response carries several `tool_use` blocks. On supported models such as `claude-opus-5-6`, it is the default. Its status is stable on each of these platforms:

- Claude API
- Amazon Bedrock
- Amazon Bedrock (bedrock-runtime)
- Claude Platform on AWS
- Claude Models on Google Cloud (Anthropic managed)
- Claude Models on Google Cloud (Google managed)
- Microsoft Foundry

All three clients' clouds appear on the list, so on each deployment the assistant should be ready for multiple `tool_use` blocks per turn.